**`"thinking": {"type": "enabled", "budget_tokens": N}`**

This `thinking` object switches on extended thinking for older Claude models, meaning those that precede the adaptive-thinking group of Opus 4.6+, Sonnet 4.6+ and Fable / Mythos 5/5.1/5.2. N is the thinking budget in tokens. Its minimum is 1024, and it must be strictly less than `max_tokens` in the same Messages API request. The fragment below uses the smallest permitted budget:

```json
"max_tokens": 16000,
"thinking": {"type": "enabled", "budget_tokens": 1024}
```